**Blocked on self-serve Claude Enterprise with credits left over**

*A teammate got cut off from Claude today, but our self-serve Enterprise account still shows plenty of prepaid credits. I thought usage only stops once credits hit zero?*

An empty balance is only one of the ways usage stops. On self-serve Claude Enterprise plans, spend limits operate alongside the credit balance. When a user hits their individual limit, or the organization-wide limit is reached, that user's usage stops even though credits remain.

Open Organization settings > Usage and look at the current spend limit status to see whether your teammate reached a limit. If so, the fix is raising it, and Owners can adjust limits at any time.